A product analyst plotted daily active users over time and was surprised to see dollar signs on the vertical axis and in the hover text. She had used the line chart from the `/build-dashboard` skill in the data plugin of Anthropic's knowledge-work-plugins repository, which formats both tooltip labels and y-axis ticks as currency through `formatValue`, the skill's number-formatting helper:

```javascript
y: {
    beginAtZero: true,
    ticks: {
        callback: function(value) {
            return formatValue(value, 'currency');
        }
    }
}
```

The tooltip callback likewise calls `formatValue(context.parsed.y, 'currency')`. Changing `'currency'` to `'number'` in both places removes the `$`. The chart's other Chart.js settings are `interaction: { mode: 'index', intersect: false }`, a legend at `position: 'top'` with `usePointStyle: true` and `padding: 20`, a hidden x-axis grid (`grid: { display: false }`), and a y-axis that starts at zero.